Latency profiling for a Claude API application draws on three sources of evidence, ordered from cheapest to most expensive. The first is the application's own timing logs, which cost nothing to read. The second is the application's code, which is also unbilled. The third is a timed baseline run, in which the current setup is executed and measured. That run makes real API calls and is billed, so it needs approval from whoever owns the spend before it starts.